Currency amounts in Claude Enterprise Analytics API responses are strings that contain a decimal number of cents, so `"41280.000000"` stands for $412.80 USD. Getting dollars takes two steps: parse the string as a decimal, then divide by 100. In Python:

```python
from decimal import Decimal

dollars = Decimal("41280.000000") / 100  # 412.80 USD
```

Stay away from binary floating-point parsing when a value might exceed several million dollars.